Specialists spending more time locating an answer than acting on it, because policies, procedures and client guidance were spread over different systems, funds and jurisdictions, was one of two problems that preceded a fund administrator's move to Claude. The other was manual document work: a person had to read, key and check each capital call, distribution and quarterly valuation, and the volume rose with every new fund. Anthropic's case study describes this as the challenge that held back growth at Alter Domus.